**How a batch job becomes a serverless function: the playbook's retail scenario, step by step**

Anthropic's Code Modernization Playbook describes platform modernization as using agentic coding solutions to transform legacy platforms into modern, scalable architectures. One route moves on-premise systems to Kubernetes clusters that gain resilience through container orchestration. The other, followed here, converts scheduled processing scripts to serverless functions that scale automatically based on demand.

**1. Start from the scheduled job.** In the sample scenario, an unnamed retail chain ran self-hosted infrastructure with automation based on cron, a job scheduler. It used Claude Code to convert this to AWS Lambda functions.

**2. Give Claude Code the path and the target.** The scenario's prompt reads: "Convert the batch job in /inventory/daily_reconciliation to a serverless function written in Python3."

**3. Process each change as it arrives.** The illustrative `lambda_handler` loops over `event['Records']`, parses each record's body with `json.loads(record['body'])` and updates stock in DynamoDB:

```python
      response = inventory_table.update_item(
        Key={
          'store_id': transaction['store_id'],
          'product_id': transaction['product_id']
        },
        UpdateExpression="SET qty_on_hand = qty_on_hand + :qty_change",
        ExpressionAttributeValues={
          ':qty_change': Decimal(str(transaction['quantity_change']))
        }
      )
```

**4. Alert at once.** When quantity on hand falls to or below the reorder point, the function sends a reorder alert without waiting for a nightly batch.

**5. Surface failures.** Exceptions are logged and then raised again:

```python
  except Exception as e:
    logger.error(f"Error processing inventory: {str(e)}")
    raise
```

According to the scenario, the move from cron-based automation to real-time updates eliminated the 24-hour delay in inventory updates and enabled real-time stock checks across stores.